Tool restrictions limit a Claude Agent SDK subagent, a separate agent instance spawned by the main agent, to specific tools, which reduces the risk of unintended actions. A `doc-reviewer` subagent with access to only Read and Grep can analyze documentation files but can never accidentally modify them. In Python, the limit is set with the `tools` field of `AgentDefinition`:

```python
from claude_agent_sdk import AgentDefinition

doc_reviewer = AgentDefinition(
    description="Reviews documentation files.",
    prompt="You are a documentation reviewer.",
    tools=["Read", "Grep"],
)
```